**Q: When I look at the prompt caching rates on Claude's pricing page, what cache lifetime do those numbers assume?**

They assume 5 minutes. The note on Claude's pricing page at claude.com/pricing reads: "Prompt caching pricing reflects 5-minute TTL." TTL stands for time to live, the period for which a cached entry is kept.

Anthropic covers extended prompt caching separately, and the pricing page points readers to that material with "Learn about extended prompt caching." The listed prompt caching prices should therefore be read as the prices for the 5-minute TTL, and anyone estimating costs for extended prompt caching should consult that separate description.